The issue triage labels of the Model Context Protocol (MCP) SDK tier system are mandatory for SDK repositories. Two tier metrics are computed from them. Triage response time runs from the creation of an issue to its first label. Critical bug resolution time runs from the moment the `P0` label, the critical priority, is applied until the issue is closed.